Whether an approved drug acts on its target as an INHIBITOR, an AGONIST, or an ANTAGONIST is recorded in the ChEMBL database as an action type. Alongside it sit a description of the interaction, such as "Cyclooxygenase inhibitor", and references that support it. This mechanism of action data is curated by hand and covers approved drugs. Claude reads it through `get_mechanism`, one of the ChEMBL connector's six primary tools.